Check the installed release of the Anthropic Go SDK before writing code that ties a Claude Managed Agents session to one agent version, since the relevant field is spelled in two ways. The dividing line is 2.16.0. A project on a release newer than that sets the singular `OfBetaManagedAgentsAgent` inside `anthropic.BetaSessionNewParamsAgentUnion`. A project still on 2.16.0 or anything older finds the same variant under the plural name `OfBetaManagedAgentsAgents`, so an upgrade across that boundary means dropping the final `s`.